**My Admin API key should be enough to add a service account to a workspace, shouldn't it?**

No, Admin API keys are not accepted there. In the Claude API's beta Organization endpoints, all five service account workspace member operations require an OAuth access token with the `org:admin` scope. You get one from a workload identity federation rule or by running:

```
ant auth login --scope org:admin
```

List and Create use the collection path, and Get, Update and Delete use the path with a service account ID:

```
GET    /v1/organizations/workspaces/{workspace_id}/service_accounts
POST   /v1/organizations/workspaces/{workspace_id}/service_accounts
GET    /v1/organizations/workspaces/{workspace_id}/service_accounts/{service_account_id}
POST   /v1/organizations/workspaces/{workspace_id}/service_accounts/{service_account_id}
DELETE /v1/organizations/workspaces/{workspace_id}/service_accounts/{service_account_id}
```

The token requirement covers the two `GET` calls as well as the writes.